Elena has a few free hours each month and wants to help build parts of the Model Context Protocol (MCP), but she does not know which teams are producing concrete work.

Those teams are MCP's working groups, whose purpose is to build concrete solutions such as Specification Enhancement Proposals (SEPs) and reference implementations, or to steward an endorsed project. The MCP working groups are:

- MCP Apps
- Core Primitives
- File Uploads
- Filesystems
- Governance
- Infrastructure
- Inspector V2
- Interceptors
- Progressive Disclosure
- Registry
- SDK
- Server Card
- Skills Over MCP
- Tasks and Events
- Transports

Elena does not need membership to take part, and she may follow as many as her time allows. After choosing one, she joins the Discord channel named in its charter and attends its call, listed on meet.modelcontextprotocol.io.